An esports league's developer updated the agent that runs match day so that it would use the newest bracket agent. Afterward, the commentary-notes agent, which had been held on an older release, was also running its newest and still untested revision.

The match-day agent is a coordinator in Claude Managed Agents on Amazon Bedrock (beta), meaning it holds a list of other agents. An update replaces that list, so the developer had correctly sent every entry. He had rebuilt the list without version numbers, however. An entry sent with no `version` (C#, Go: `Version`) moves to that agent's latest version, and the commentary entry did exactly that.

When pointing a coordinator at one agent's new version, send the whole list, change the `version` on that one entry, and keep the `version` of every other entry. To repair this case, he resends the list with the commentary agent's earlier version named.